GetSearchablePDF is a plugin listed in the Claude marketplace on claude.com. Superdocs made it, and the listing carries the label "Anthropic verified". According to that listing, the plugin takes scanned PDFs and images and turns them into searchable PDFs. The text in the resulting files can be selected and copied.